**Q: What is Claude supposed to do when a proposal draft lacks a number?**

Mark it and ask. The grant-rfp-writer skill in Anthropic's Small Business plugin tells Claude that a missing number, reference, or credential gets a gap marker, a note left in the draft. Its drafting reference gives this sample:

```
[NEEDS RAY] Section 3, past performance ref #3 — need the contract value
and period for the Millbrook school district job. Says "approximately
USD 200k" in the 2024 proposal; the solicitation wants exact figures.
```

A good marker has three properties. It names who can answer, it says exactly what is needed, and it says why the placeholder is not good enough.